**We canonicalize emails everywhere to prevent duplicate accounts: tags removed, dots gone. Should Claude sign-ins get the same treatment?**

No. When you compare the ID token's `email` claim with a stored address for Sign in with Claude (beta), keep the dots and anything after a `+`. After you lowercase only A to Z, the whole addresses must be identical, so `jo+news@example.com` and `jo@example.com` are different. An account whose address differs from the claim doesn't have your user's address, and you leave it unchanged.

Shortcuts fall under the same limit. Don't upsert on the address, and don't let an authentication library link accounts by email address, unless it follows every rule for creating or linking the account, including this comparison and the check of the `email_verified` claim.